**Which scope applies a template to Zoom Phone common areas?**

Applying a template to Zoom Phone common areas is not listed under the general `phone:write:common_area` scope. It has its own granular OAuth scope, `phone:write:apply_template_to_common_areas:admin` or `phone:write:apply_template_to_common_areas:master`. The granular scopes reference in the partner-built Zoom plugin (anthropics/knowledge-work-plugins) attaches that pair to the endpoint called "Apply template to common areas".